# Sorting exercise: three workloads and where each belongs

Claude Platform supports two ways of pairing models. With an **advisor**, a smaller model (the executor) drives the agent loop and escalates on demand to a frontier model for plans and corrections. With an **orchestrator**, the frontier model drives the loop: it plans, dispatches bulk work to other models and synthesizes what comes back. Sort the workloads below before reading the verdicts.

**Workload A: nobody has yet tried different effort levels.** Neither pairing applies yet. Sweep effort on the current model first, since most workloads need nothing more. If the sweep leaves a quality gap, price the stronger model by itself at low effort. A pairing is worth building only when it beats the single model's whole curve of score against spend.

**Workload B: a coding agent repairs one bug over many turns, with a few real decisions along the way.** This is serial work that is hard in spots, the shape suited to an advisor. Spending on the frontier model rises with how often the executor gets stuck. There are three places to switch it on: add the advisor tool (a beta feature) to a request, give a Claude Managed Agents session an advisor, or use the advisor tool in Claude Code.

**Workload C: a large set of unrelated documents, more than one context window in total, each needs the same check.** Work that fans out across genuinely independent files, documents or cases suits an orchestrator, and the fit is strongest when it exceeds a single context window. Here the frontier bill depends on how hard the pieces are to coordinate.

Workloads B and C are candidates only. Both still go through the steps listed for workload A.